**Choosing a destination in contact-actions**

The contact-actions skill in the partner-built Common Room plugin tells Claude to recommend one destination, such as a sequence, campaign or call list, and to explain why. If the category of action isn't allowed, Claude is to stop. A workspace admin can allow that category under Settings > OAuth clients > Allowed actions.